**Finding which scan project settings were changed**

To learn which settings someone changed on a Claude Code Security scan project, look in the Compliance API feed (`GET /v1/compliance/activities`) for `claude_code_security_scan_project_updated` activities whose `action` is `"settings_updated"`. The names of the changed settings, such as `"scan_effort"`, appear as strings in the optional `updated_fields` array. With any other action, including `"archived"`, `"paused"` or `"created"`, that array holds nothing.